After rating her software company on leadership, data, funding and several other areas, a chief technology officer arrives at a total of 37 and wants to know how ambitious the AI rollout should be. She used the readiness matrix in Anthropic's Enterprise AI Transformation Guide, which scores eight dimensions from 1 to 6 each. The matrix's scoring guide classifies 30-48 points as High Readiness, the top of its three bands. Its advice for that band is to "Launch comprehensive transformation with multiple pilots across functions." Her 37 falls inside the range, so the recommended path is several pilots spread over different functions of the business. The two lower bands, 16-29 and 8-15 points, are advised to start with limited numbers of pilots and to work on gaps or governance.